A Team or Enterprise user who wants Claude to coordinate between Excel, PowerPoint, Word, and Outlook starts with cross-app mode switched off, while a Pro or Max user starts with it already on. The setting is per-device, so each host that will be used for coordination needs it enabled. To change it, open Settings in each Claude for Microsoft 365 add-in and turn on the option named "Let Claude work across files".